# Questions and Answers on Working With and Buying Charlotte AI

*These questions concern CrowdStrike Charlotte AI, the agentic security analyst from CrowdStrike that is powered by Claude.*

**Does a team need to write code to create its own security agent?**
No. Charlotte AI AgentWorks, the part of Charlotte AI used for custom agents, takes instructions in natural language. Defenders state the agent's goals, define its data and control its behavior without writing code.

**Does AgentWorks cover more than the initial build?**
Yes. It handles four activities: building, testing, deploying and managing security agents.

**What part does the analyst play once an investigation is under way?**
The analyst guides it. Charlotte AI supports human-agent collaboration through a dynamic canvas, where the analyst's expertise and the product's autonomous reasoning are fused. Guidance happens in real time and takes the form of injecting context and setting priorities. The Claude Marketplace listing says this lets analysts "drive sharper, faster analysis."

**How do these two kinds of human control differ?**
In AgentWorks, defenders shape an agent's goals, data and behavior. In the canvas, analysts direct an investigation while it is in progress.

**Where can an organization buy Charlotte AI?**
The product is available through the Claude Marketplace.

**Can an existing commitment to Anthropic count toward the purchase?**
It can. If an organization has an existing Anthropic commitment, it can apply that commitment when buying Charlotte AI through the Claude Marketplace.